**Q: What can I do with Claude Tag Slack channels through the Anthropic TypeScript SDK? I need method names, routes and return types.**

The beta resource `client.beta.organization.claudeTag.slackChannels` has five methods:

| Method | Request | Returns |
|---|---|---|
| `create({ ...params })` | POST /v1/organizations/claude_tag/slack_channels | `BetaClaudeTagSlackChannel` |
| `list({ ...params })` | GET /v1/organizations/claude_tag/slack_channels | `BetaClaudeTagSlackChannelsPageCursor` |
| `retrieve(id, { ...params })` | GET /v1/organizations/claude_tag/slack_channels/{id} | `BetaClaudeTagSlackChannel` |
| `update(id, { ...params })` | POST /v1/organizations/claude_tag/slack_channels/{id} | `BetaClaudeTagSlackChannel` |
| `delete(id, { ...params })` | DELETE /v1/organizations/claude_tag/slack_channels/{id} | `BetaClaudeTagDeletedSlackChannel` |

`create` and `list` take only the request parameters, while the other three take an `id` first. An update is sent as a POST to the path that ends in `{id}`.